Before applying Anthropic's listed Claude Managed Agents rates to a cost estimate, check which platform runs the sessions. On one platform those rates don't hold, because AWS is the party that bills Claude Managed Agents usage there. An estimate built from Anthropic's Managed Agents rates is therefore not valid for sessions on Amazon Bedrock.